`disableDirectMcpSkills` controls skills that come from MCP servers other than claude.ai connectors in Claude Code. A `true` in any admin source (remote settings, an MDM or OS-level policy, or a managed settings file) turns those skills off. To turn them on, set `false` in the highest-ranked admin source that your organization uses. Claude Code ignores a `false` placed in the HKCU registry. Skills from MCP servers require Claude Code v2.1.331 or later.

```json
{
  "disableDirectMcpSkills": false
}
```